A new assistant spends her mornings gathering material for meetings from Filevine: a project here, the people attached to it, a few files, some notes and the open to-do items. She wonders which of these Claude could pull up for her.

The Filevine API Connector, offered in the Claude marketplace, is meant for retrieving and working with Filevine data. Its listing names five kinds: projects, contacts, documents, notes and tasks. Those match everything on her morning list. The listing also extends the scope to "other supported Filevine resources and workflows", so the five named kinds are examples, and anything further depends on whether it is supported.

She would add the connector with the "Add to Claude" button on the Filevine listing and then work with that data from Claude.